**Samples Validation (Zoom plugin, virtual-agent skill)**

Samples Validation is a reference file in the virtual-agent skill of the Zoom plugin, a partner-built Claude plugin kept in the anthropics/knowledge-work-plugins repository on GitHub. The file is named `samples-validation.md`, and it records that two Zoom sample repositories were validated, one for Android and one for iOS:

```
https://github.com/zoom/virtual-assistant-android-sample
https://github.com/zoom/virtual-assistant-iOS-sample
```

For these two repositories, the file lists the latest commits observed, the patterns it confirmed, and the contradictions and caveats it found.